Some inputs are hard to express as plain text because the space of choices is large, visual, or structural. A user may ask for a visual tool, an explorer, or an interactive playground for a topic like that. Requests of this kind, and especially those involving such input spaces, are the cases for which the README of Anthropic's Playground plugin recommends using the plugin.